A library-catalog assistant's team built its IAM roles with in-house tooling and now wants a different KMS key on the Amazon S3 bucket it registered for Enterprise Frontier Safeguards (beta) customer-owned storage. Changing only the bucket's default encryption got the attach refused. The full sequence is:

1. Delete the External Storage, the bucket's registration.
2. Let every role except `media-erasure` use the new key, including where the `transcripts` and `review` roles' write conditions name the key.
3. In the new key's policy, let Amazon S3 call `kms:GenerateDataKey`.
4. Set the bucket's default encryption to the new key by its key ARN. The key must meet the requirements for an own-tooling bucket key.
5. Register the bucket again and activate it.

A setup with fixed role names, such as `anthropic-efs-ingest`, needs a new bucket instead of re-registration.